**I'm new to the compliance feed and saw `"failed_open"` on a project document record. What is that field telling me, and what else can it say?**

That value belongs to `inference_hooks_not_checked_reason`, an optional field in the Compliance API activity feed (`GET /v1/compliance/activities`). It appears on `claude_project_document_uploaded`, where it explains why the document was stored with no verdict from the Inference hooks endpoint, and on `claude_project_document_updated`, where it gives the same explanation for the new content that replaced a document in place.

The possible values are `"circuit_breaker_tripped"`, `"failed_open"` and `"unspecified"`, and the field can also be null. Any of those three strings means the content was saved without a verdict. The reverse doesn't hold: a missing field does not prove that a check ran.